The "Seed doc prompt" is the fifth step of the close in the matter-close skill, which ships in the litigation-legal plugin of Anthropic's claude-for-legal repository. At this step the skill asks for the path to a document related to the resolution, such as a settlement agreement, a final order or a dismissal, if one is available. Supplying the path is not required.